**My understanding is that pptx-author in Meeting Prep Agent works by controlling an open PowerPoint document, so I'd need Office running. Correct?**

That's the reverse of how it works. The pptx-author component of the Meeting Prep Agent plugin, listed in the Claude marketplace, produces a .pptx file on disk instead of driving a live PowerPoint document. The listing calls this approach "headless". It is intended for managed-agent sessions with no open Office app, where the output is a saved PowerPoint file and not a set of edits to a presentation that is open on screen.